**Q: Can I give one busy workspace more throughput than our organization's limit by setting a bigger number on it? The API accepted the value when I tried.**

Acceptance does not mean the higher number is enforced. The Claude API's Set Workspace Rate Limits endpoint (`POST /v1/organizations/workspaces/{workspace_id}/rate_limits/{rate_limit_id}`) stores a workspace override even when it is above the organization's own limit. The organization limit still applies, however, so the lower of the two values is the one enforced.

Suppose the organization's `requests_per_minute` limit were 1,000 and you set the workspace override to 5,000. The 5,000 would be saved, and 1,000 would be enforced. An override of 200 on the same workspace would be enforced, because it is the lower figure.